# Lab exercise: a two-message conversation with a self-hosted Claude Managed Agents session

**Before you begin.** Access to self-hosted Claude Managed Agents comes through your Anthropic account team. Members of a Claude Console organization that already has it sign in and switch to that organization. You also need a running server, with `ANTHROPIC_BASE_URL`, `ANTHROPIC_API_KEY`, `AGENT_ID` and `ENVIRONMENT_ID` set in your shell.

**Step 1.** Use the Python SDK to create the session with its opening message attached. The agent begins immediately.

```python
import os

from anthropic import Anthropic

client = Anthropic()
session = client.beta.sessions.create(
    agent=os.environ["AGENT_ID"],
    environment_id=os.environ["ENVIRONMENT_ID"],
    initial_events=[
        {
            "type": "user.message",
            "content": [{"type": "text", "text": "List the files in the working directory."}],
        },
    ],
)
print(session.id)
```

**Step 2.** Export the printed `sesn_` ID as `SESSION_ID`, and pass it to `ant beta:sessions connect` to follow the session. The **Sessions** page of your server's browser console also shows the status, but a session started with the server API key is visible there to administrators alone.

**Step 3.** Continue only when the status is idle. The next script quits at the end of a turn, so a first turn that is still running could finish and stop the script before your second reply comes.

**Step 4.** Open the stream, and send from inside it. Events that occur before a stream opens are not delivered on it.

```python
import os

from anthropic import Anthropic

client = Anthropic()
session_id = os.environ["SESSION_ID"]

with client.beta.sessions.events.stream(session_id) as stream:
    client.beta.sessions.events.send(
        session_id,
        events=[
            {
                "type": "user.message",
                "content": [{"type": "text", "text": "Which file is the largest?"}],
            },
        ],
    )
    for event in stream:
        if event.type == "agent.message":
            for block in event.content:
                if block.type == "text":
                    print(block.text, end="")
        elif event.type == "session.status_idle":
            if event.stop_reason.type != "requires_action":
                break
        elif event.type == "session.status_terminated":
            break
```